**A conversation about adding attachments to a Python browser agent**

Mira maintains a driver class, `MyBrowser`, built on the beta browser toolset in Anthropic's Python SDK. Tom wants Claude to attach a spreadsheet to a web form.

**Tom:** I wrote the `file_upload` method. Is that enough?

**Mira:** It's one of four pieces. The member starts out disabled, so `configs` has to turn it on. It also requires `confirm`, a callable that returns `True` or `False` for each call about to run. The fourth piece is a `file_policy`.

```python
from anthropic.tools.browser import BetaLocalFilePolicy

browser = MyBrowser(
    backend,
    configs={"file_upload": {"enabled": True}},
    confirm=confirm,  # our approval callable
    url_policy=url_policy,  # our check on navigate URLs
    file_policy=BetaLocalFilePolicy(
        upload_roots=["/task/uploads"],
        download_dir="/task/downloads",
        expose_download_paths=False,
    ),
)
```

**Tom:** What happens if I skip the policy?

**Mira:** Each upload that gives a path or a document ID gets refused.

**Tom:** Could I symlink the spreadsheet into `/task/uploads` from my home directory?

**Mira:** The SDK follows the link, finds that the real path is outside the upload roots, and refuses it. Put the file itself there. That single directory should hold the task's files and nothing else.

**Tom:** We may move to a hosted browser later.

**Mira:** Then this policy stops protecting us. `BetaLocalFilePolicy` checks the filesystem of the process running the SDK, so it covers only a browser sharing that filesystem. A remote one needs a different setup.

**Tom:** The form sends back a receipt. Can Claude open it with the shell tool?

**Mira:** Keep the download directory where the shell and file tools can't reach it. A downloaded file isn't read into the conversation or executed until a person makes that decision.